**Interview questions on interleaved thinking, with strong answers**

These questions suit a candidate who will build tool-using agents on Claude Platform with a supported model such as Claude Sonnet 5.6.

**1. Define interleaved thinking in two sentences.**
It is thinking that takes place between tool calls, so Claude can weigh a returned result before the next call or the final answer. In its absence, Claude thinks one time, at the start of the turn.

**2. Your agent needs to call four tools in sequence. Is interleaved thinking a prerequisite?**
No. Claude Sonnet 5.6 can chain tool calls either way. The feature governs where thinking shows up in the turn.

**3. Who decides whether a given result gets thought about?**
Claude does. Interleaved thinking is a part of adaptive thinking, the mode in which Claude determines when a result needs more thought, so some results may be followed by thinking and others by an immediate call.

**4. How do the Messages API and Managed Agents differ here?**
The Messages API has interleaved thinking on by default. In Managed Agents it is always on, as part of the adaptive thinking that Managed Agents sets. A weak answer treats "on by default" and "always on" as the same statement.

**5. Logs show reasoning in the middle of a long tool loop. What is it, and what does it affect?**
That is interleaved thinking at work. It has to be counted when setting output limits or estimating cost for a task with many tool calls.

**6. A designer wants users to see "Checking your order" between calls, and no reasoning. What do you reach for?**
Progress updates, which give users a status line between calls. Displaying Claude's thinking would put reasoning on screen, the outcome that the designer ruled out.